**`open_telemetry:` as a hash of client settings (Ruby)**

In the Anthropic Ruby SDK, `open_telemetry:` carries a client's OpenTelemetry settings into `Anthropic::Client.new`. Its value can be a hash. The `tracer_provider:` key names the tracer provider, the object that spans come from, and `OpenTelemetry.tracer_provider` is one value for it. The `traces:` key holds a nested hash of trace settings, including `content_mode:`. The option name is spelled with an underscore between "open" and "telemetry".

```ruby
client = Anthropic::Client.new(
  open_telemetry: {
    tracer_provider: OpenTelemetry.tracer_provider,
    traces: {content_mode: :content}
  }
)
```